The 5-minute TTL (time-to-live), the default in Claude prompt caching, keeps an entry warm indefinitely when requests sharing the prefix start less than 5 minutes apart. Every such request refreshes the entry. Continuous traffic fits this pattern, as do agent loops whose turns generate in well under 5 minutes. For these workloads the default is strictly cheaper, and the 1-hour TTL brings only its doubled write price.

```json
"cache_control": {"type": "ephemeral"}
```